The sidebar in Jamal's developer tool shows how many jobs the agent has running in the background. He computes the number by adding one at each start event and subtracting one at each later notification, and the count drifts whenever his pairing logic slips.

Version 0.3.203 of the Claude Agent SDK for TypeScript added a system message that removes the arithmetic: `background_tasks_changed`. It carries the full set of live background tasks on every membership change. Consumers can therefore track background activity as a level, meaning the current state, instead of pairing `task_started` and `task_notification` edges. On 0.3.203 or later, Jamal can replace his stored list with the set in each `background_tasks_changed` message and display its size in the sidebar.